`APIResponse`, together with its three helper classes, forms a complete Pydantic schema for an API response body. It is written for structured outputs on Claude Platform, where Claude's reply follows a JSON schema sent with the request.

```python
from pydantic import BaseModel


class Payload(BaseModel):
    message: str


class APIError(BaseModel):
    code: str
    detail: str


class Metadata(BaseModel):
    request_id: str


class APIResponse(BaseModel):
    status: str
    data: Payload
    errors: list[APIError] | None = None
    metadata: Metadata
```

In the Anthropic Python SDK, the top-level class is passed to `client.messages.parse` as `output_format=APIResponse`. These four class names are the developer's own definitions.